Server-side fallback leaves certain refusals unretried, even though this Claude API beta exists to retry refused requests on another model. Refusals in an excluded category are never retried. Requests with a schema, meaning structured outputs or strict tool use, get no fallback in some cases. A refusal that arrives in a stream while a tool-use block is open is not retried either; the developer retries that request and redeems the fallback credit.